**I assume the Framer plugin for Claude only edits text. It can't touch layouts or build pages that match my design, right?**

That assumption is mistaken. Updating copy, meaning the written text on a site, is only one of four capabilities named in the Framer plugin's Claude marketplace listing. According to the listing, the plugin can also create pages using your site's existing styles and components, so a new page draws on what the site already has. It can adjust layouts as well. The fourth capability is managing CMS collections, where CMS stands for content management system. In the listing's own words: "Create pages using your existing styles and components, adjust layouts, update copy, and manage CMS collections."